**Decision guide: will sign-in with Claude reach your connector's audience?**

Claude can serve as a sign-in option for an MCP connector. People choose it in a dialog box that asks **How do you want to sign in?** Whether they see that dialog box depends on their Claude plan, so weigh eligibility and audience before building.

**Are you eligible?** The option is in beta and is intended for developers of a remote connector with a Verified listing in the Connectors Directory. If the connector isn't listed yet, submit it first. Setup happens through an OAuth app that you create in the Claude Console.

**Which plans do your users have?**

| Plan | When the dialog box appears |
|---|---|
| Free, Pro, Max, Ultra | When the person adds the connector, and on a retry of an unfinished first sign-in |
| Team | When a member first connects it, and on a retry of an unfinished first sign-in |
| Enterprise | Only on the connector's test page |

If most of your users are individuals on Free, Pro, Max, or Ultra, the choice reaches them at the moment they add the connector.

If you serve Team organizations, expect the choice to reach members one by one as they first connect. An Owner who adds the connector for the organization does not get the dialog box.

If you serve Enterprise organizations, the dialog box alone won't reach them, because it is limited to the test page. Plan to support auto-connect too.

One exception applies to every row: the Claude mobile apps never show the dialog box, whatever the plan.